**Keeping a managed cloud credential and still using the console connection**

An organization may need to leave a cloud credential, such as `AWS_ACCESS_KEY_ID`, in its computers' managed settings while Claude Code uses an Enterprise Admin Console base URL that isn't the provider's own service address. That is possible only with no custom request headers in the managed settings or on the **Connection** page, and a **Credential kind** other than **Identity provider sign-in (OIDC)**. If both hold, repeat the console's address in the managed settings and have developers restart Claude Code. The variable is, for example, `ANTHROPIC_BEDROCK_BASE_URL`. For Microsoft Foundry it is `ANTHROPIC_FOUNDRY_BASE_URL`, replacing `ANTHROPIC_FOUNDRY_RESOURCE`.